**`send_x_api_key` as a Ruby middleware lambda**

`send_x_api_key` is a two-line lambda that moves the Claude API key from `authorization` to `x-api-key` in the Anthropic Ruby SDK for API version `2026-10-21`, for proxies that read `X-Api-Key`.

```ruby
send_x_api_key = lambda do |req, nxt|
  next nxt.call(req) unless req.headers["authorization"] == "Bearer #{api_key}"
  nxt.call(req.with(headers: {**req.headers.except("authorization"), "x-api-key" => api_key}))
end

client = Anthropic::Client.new(api_key: api_key, middleware: send_x_api_key)
```

Its first line passes along untouched any request that doesn't carry the key, such as one redirected to another origin. `Anthropic::AWSClient` has no `middleware:` argument, so there you pass `request_options: {middleware: send_x_api_key}` with each request.